When someone creates, reviews or changes `.agent` files or `aiAuthoringBundle` metadata, that activity is among the triggers for one skill in the Claude marketplace plugin Agentforce ADLC. The skill handles seven tasks on agents written in Agentforce Agent Script: building, modifying, auditing, repairing, optimizing, debugging and deploying them. It goes by the name `agentforce-generate`.